The tenant admin portal in Claude for Government is where a tenant administrator rotates or revokes keys that were created in that portal. The page is **Settings > Admin API keys**, or **Settings > Compliance API keys** if the portal shows that instead. The steps match those for organization admin portal keys. To rotate, create a key with the same read choices, switch the tool, confirm that data arrives, and revoke the old key. To revoke, click **Revoke** in the key's row and in the dialog.